Graded work ends in an artifact, and that artifact has to land somewhere the client can later collect it. For a Claude Managed Agents (beta) session running an outcome (a goal scored against a rubric), the agent places deliverables in the directory `/mnt/session/outputs/`. One deployment type is excluded. On a self-hosted sandbox the directory does not exist, so this output location does not apply there.